Streaming a session thread with `GET /v1/sessions/{id}/threads/{id}/stream` on Claude Platform on AWS uses the same IAM permission as reading the session's metadata, events, event stream (the conversation history), resources and threads. Listing sessions at `GET /v1/sessions` is separate and uses `ListSessions`. The shared permission arrives by `Get*` wildcard in `AnthropicLimitedAccess`, `AnthropicInferenceAccess` and `AnthropicReadOnlyAccess`, and by explicit grant in `AnthropicSelfHostedEnvironmentAccess`, so all four managed policies expose conversation history. The action is `GetSession`.